A team building a monitoring panel wants two numbers whenever the Claude API returns a 429: the ceiling they ran into and the quota they still have. The response headers supply both. For the ceiling, read the headers named in the form `anthropic-ratelimit-*-limit`. For the quota still available, read those in the form `anthropic-ratelimit-*-remaining`.